`eval/replay.md` is the file in Anthropic's On-Call Kit (GitHub repository anthropics/oncall-kit, a reference implementation that is not maintained) that defines the replay evaluation, the procedure that grades the kit's incident playbooks. It names four moments for running the evaluation: Phase 3 of setup, where it serves as the gate for whether the playbooks mined from past incidents work; daily during the shadow period; after any substantial playbook change; and after major infrastructure changes. A slow calendar cadence, set at quarterly, backstops all four.